A Python application that traces its Claude API calls with OpenTelemetry may want one Anthropic SDK client to stay silent. After a tracer provider is registered, a plain `Anthropic()` client emits spans, so opting out takes an explicit value on the client in question. Construct that client with `open_telemetry=False` and its spans are turned off.

```python
from anthropic import Anthropic
from opentelemetry import trace

trace.set_tracer_provider(provider)  # provider: a configured TracerProvider

client = Anthropic()                            # emits spans
quiet_client = Anthropic(open_telemetry=False)  # spans off
```